**Launch day for attribution: what open conversations lose**

Picture a customer that buys Claude API access from you and has conversations running when you deploy end-customer attribution. Those conversations began with no ID and now carry one. The API can discard their earlier thinking blocks, handling them as it handles blocks from another account, and a model such as `claude-opus-5-6` then responds without that reasoning. This outcome is expected, and you should go ahead and send the ID. It stems from a mid-conversation switch to or from a `passthrough` user profile ID.